Marta advises foreign families who want to buy homes in Spain. She already works in Claude for much of her day, and she wonders whether she can bring Spanish property information into it from a specialist provider.

The Claude marketplace lists a plugin for this subject called Fragua Data Spain. It provides Spanish real estate insights, and those insights come from Fragua by Atlas Real Estate Analytics. The listing describes it in one line: "Spanish real estate insights from Fragua by Atlas Real Estate Analytics."

It suits Marta because its country is Spain and its subject is real estate. To get it, she opens the listing at claude.com/marketplace/plugins/fragua-data-spain and selects "Add to Claude", which opens in a new tab.